# Troubleshooting: task-tracking tools in the TypeScript Agent SDK

Claude Code has five tools for tracking tasks: `TodoWrite`, `TaskCreate`, `TaskGet`, `TaskUpdate` and `TaskList`. These entries cover surprises when consuming their results from the TypeScript Agent SDK.

## None of the five tools is available

Check the model. From Claude Code v2.1.268, which the TypeScript Agent SDK bundles from v0.3.268, these tools are on by default only for Claude Opus 4.7, Claude Sonnet 4.6, Claude Haiku 4.5 and earlier models. Any other model requires you to opt in. That includes a model ID that Claude Code doesn't recognize.

## The code waits for `TodoWrite`, but Task tool results arrive

Where the tools are available, Claude Code supplies the four Task tools (`TaskCreate`, `TaskGet`, `TaskUpdate`, `TaskList`). It supplies `TodoWrite` in their place when `CLAUDE_CODE_ENABLE_TASKS=0` is set. Either set the variable or handle the Task outputs.

## The `TodoWrite` parser finds no single list

`TodoWriteOutput` holds two lists. `oldTodos` is the list before the call and `newTodos` is the list after it. Each item has `content`, `activeForm` and a `status` of `"pending"`, `"in_progress"` or `"completed"`. Render `newTodos` to show the updated list.

## A newly created task shows an empty description

`TaskCreate` returns a `task` object with the assigned `id` and the `subject`. The `description` that Claude Code saved is included on Claude Code v2.1.317 or later. Since the SDK release tracks the bundled Claude Code patch number, that corresponds to SDK v0.3.317 or later. Read `task.description`, and when it is absent, use the streamed `tool_use` input instead:

```typescript
function describe(
  out: { task: { id: string; subject: string; description?: string } },
  descriptionFromToolUseInput: string | undefined,
) {
  return out.task.description ?? descriptionFromToolUseInput;
}
```

Here `descriptionFromToolUseInput` is the value that your code captured from the streamed `tool_use` input.